**Q: I set `CLAUDE_CODE_AUTO_COMPACT_WINDOW` to 50000 in Claude Code, figuring any number works. Will it really use a 50,000-token window?**

It won't. The `CLAUDE_CODE_AUTO_COMPACT_WINDOW` environment variable has a minimum of 100k tokens, and Claude Code treats a value that reads as fewer tokens as that minimum. A value that isn't a usable size at all is handled differently: Claude Code ignores it. Each case has its own warning:

```
CLAUDE_CODE_AUTO_COMPACT_WINDOW="<value>" reads as <N> tokens, so Claude Code treats it as the 100k minimum
CLAUDE_CODE_AUTO_COMPACT_WINDOW="<value>" isn't a usable size, so Claude Code ignores it
```

The first warning shows how many tokens your value was read as, which helps you confirm that Claude Code interpreted it the way you intended.